**I've got tool clearing running, but I want finer control: skip tiny cleanups, protect one tool, and maybe drop inputs too. Possible?**

All three are options on the `clear_tool_uses_20250919` edit in the beta Messages API's `context_management` parameter (`POST /v1/messages`).

`clear_at_least` (`type: "input_tokens"` with a `value`) sets a minimum: context is modified only if at least that many tokens can be removed. `exclude_tools` lists tool names whose uses are preserved from clearing. `clear_tool_inputs` is either a boolean for whether to clear all tool inputs or a list of strings naming specific tool inputs to clear.

```json
{
  "type": "clear_tool_uses_20250919",
  "clear_at_least": {"type": "input_tokens", "value": 2000},
  "exclude_tools": ["my_notes_tool"],
  "clear_tool_inputs": true
}
```

The tool name and the number are examples; place the object in `edits`.